A founder of a telehealth company is the Primary Owner of its Claude Enterprise organization, which has never enabled HIPAA. His plan is to switch it on for a week as a trial, see how the team reacts, and handle the broader setup later as a second step.

Neither part of that plan works. When the Primary Owner enables HIPAA for the first time, the unified HIPAA configuration is applied in the same step. This Enterprise setting lets the Business Associate Agreement (BAA) with Anthropic cover chat, local Claude Code and Cowork, and several cloud features under one configuration. Enabling HIPAA can't be undone from organization settings.

He should first download and review the BAA and the Implementation Guide, then complete the preparation for a chat-only move, including recording current settings, having members back up local work, and updating Claude Code and Claude Desktop.